The volunteer who maintains a book club's website wants a live roster beside the embedded call. It should grow when readers arrive, shrink when they go, and refresh when someone's details change.

Three user events in the Zoom Meeting SDK Web Component View, the embeddable Zoom meeting UI, match those cases. The Component View skill of the partner-built Zoom plugin in anthropics/knowledge-work-plugins describes them this way: `user-added` delivers users who joined, `user-removed` delivers users who left, and `user-updated` delivers users whose properties changed.

Each payload is an array, so the handler should loop over it. The skill's `user-added` example uses `payload.forEach` and reads each user's `displayName`:

```javascript
client.on('user-added', (payload) => {
  payload.forEach(user => {
    console.log('Name:', user.displayName);
  });
});
```

The volunteer subscribes to `user-removed` and `user-updated` in the same way with `client.on()`.